Study Assessments and Procedures is Section 8 of `FDA-Clinical-Protocol-Template.md`, the protocol template in the clinical-trial-protocol skill of Anthropic's anthropics/healthcare repository. It is divided into 8.1 Efficacy Assessments, 8.2 Safety and Other Assessments, 8.3 Adverse Events and Serious Adverse Events, and 8.4 Unanticipated Problems. Subsection 8.4 has three parts: 8.4.1 Definition of Unanticipated Problems (UP), 8.4.2 Unanticipated Problem Reporting, and 8.4.3 Reporting Unanticipated Problems to Participants.